**Q: How do I get `respx` or `pytest-httpx` to intercept `anthropic` Python SDK 1.x requests again under pytest?**

Both tools patch `httpx`, while SDK 1.x uses the `httpx2` fork. Calling `httpx2.alias_httpx()` makes `import httpx` resolve to `httpx2`, but it has to run before those tools and your test modules load. Load it as an early pytest plugin. First create the plugin file:

```python
# tests/_alias_httpx.py
import httpx2

httpx2.alias_httpx()
```

Then register it in `pyproject.toml`:

```toml
[tool.pytest.ini_options]
addopts = "-p tests._alias_httpx"
pythonpath = ["."]
```

Timing matters because the call raises `RuntimeError` when `httpx` or `httpcore` has already been imported. If your configuration already sets `addopts`, add the flag to the existing value and keep what is there.